**Which dataset answers which question in a claims screen**

Is a code valid, and what does it describe? ICD-10-CM data from NLM Clinical Tables answers that. What medical-necessity policy applies? A cached CMS Coverage (LCD/NCD) index covers it, and that index feeds adjudication of findings from detector D4. What are a provider's taxonomy and status? Those come from the NPI Registry. Together these make up the enrichment used by the fraud-detection skill in Anthropic's anthropics/healthcare GitHub repository.